The address mcp.server4agent.com is the endpoint reached by a connector named Server4agent. That connector is one of two items in a Claude marketplace plugin; the other item, named server4agent with a lowercase first letter, handles the building and hosting of projects at a live URL. Together the connector and the build-and-host component make up what the Server4Agent plugin includes.